Listings on a used-bicycle marketplace arrive as rough notes, and a Java service should have Claude tidy each one. The developer's list of needs is short: a way to describe the request, name the model, read the reply and see why generation ended. No experimental features are involved.

One package of the Claude API Java SDK covers that list. `com.anthropic.models.messages` holds the non-beta request and response types, which are the ones that `client.messages()` uses:

```java
import com.anthropic.models.messages.MessageCreateParams;
import com.anthropic.models.messages.Model;
import com.anthropic.models.messages.Message;
import com.anthropic.models.messages.StopReason;
```

The classes whose names begin with `StructuredMessage` (written `StructuredMessage*`) are in this package too.

One name needs care. A second `MessageCreateParams` exists in `com.anthropic.models.beta.messages`, meant for `client.beta().messages()`. Because the marketplace service calls `client.messages()`, it imports the class from `com.anthropic.models.messages`.